Picture a Claude API debugging agent that has to scan dozens of log files to learn which service failed first. The main loop needs the answer, not the log contents. Running that scan in a separate nested loop, possibly on a cheaper model, keeps the bulky tool output there and returns one line. This pattern is called a subagent. If the deciding model must weigh the log details itself to reach a sound judgment, the step belongs in the main loop.